Finding the right web platform guide for a coding agent's task does not have to involve an API key. An offline search model, described as CPU-efficient, can handle the lookup instead. This is how the Modern Web Guidance skill from the Claude marketplace picks out the guides that are relevant to the work at hand.